**Starting a named MCP server in one line of Python**

Creating the server object is the shortest step in building a Model Context Protocol (MCP) server in Python: after one import, it takes one line. You pass the name you want for the server as the first argument and keep the result in a variable such as `mcp`. With version 1 of the MCP Python SDK, the class that does this is `FastMCP`:

```python
from mcp.server.fastmcp import FastMCP

mcp = FastMCP("DocumentMCP", log_level="ERROR")
```

Here the server is named `DocumentMCP` and its log level is `ERROR`. Version 2 calls the class `MCPServer`, so these lines need version 1.